A clinic's office manager keeps a rota whose heading stretches across several columns joined into one wide box. A script meant to update that heading fails when it tries to write into the middle of the box.

Anthropic's xlsx skill, in the anthropics/skills repository, covers this among its notes on openpyxl, the Python package it uses to create and edit workbooks. In a merged range, only the top-left cell, called the anchor, can be written. Every other cell in the range is a `MergedCell`, and its `.value` is read-only.

If the heading is merged across A1 to D1, the script writes to A1 and leaves B1, C1 and D1 alone:

```python
sheet['A1'] = 'Weekly rota'
```

The skill's rule is short: "write the top-left anchor only."